Right after logging in to the Claude Science desktop app for the first time, a cautious postdoc faced a series of questions and stopped. He worried that a wrong answer would lock him in and that he'd have to start over to fix it.

Those questions are the app's setup wizard, which runs after sign-in. It walks through three things: enabling connectors and skills, setting which websites Claude can access, and choosing whether memory is on. None of the answers is permanent, since each can be changed at any time in Settings. He could leave memory off during setup, for example, and turn it on later.

The wizard is part of the standalone desktop app, which has closed. Access ended December 16, 2026 (January 8, 2027 for Enterprise), and Claude Science is now in Claude.